**When I apply an Anthropic Terraform provider example, is what ends up in my state file and saved plans hidden or encrypted somehow?**

Don't assume so. The examples README in the `anthropics/terraform-provider-anthropic` repository warns: "State and saved plans contain your configuration in plain text." The warning covers both artifacts, the Terraform state and any plan you save. It appears with the instructions for running an example, and the README sends readers to guidance titled "Keep state and plans safe" for how to handle these files. Reading that guidance before you run `terraform apply` on an example is sensible.